The Claude Enterprise plan is priced at US$20 plus tax per seat per month, billed annually. Usage is charged at API rates, based on what the team uses. Anthropic requires an annual commitment and a minimum of 20 seats. Usage limits apply, and both price and plans are subject to change at Anthropic's discretion.